**If `pitch-agent` needs a model built, how does the request reach Model Builder? What routes it there?**

A script does the routing. In Anthropic's anthropics/financial-services repository, when the Model Builder managed agent is invoked from `pitch-agent`, the calling agent's `handoff_request` is routed to Model Builder by `scripts/orchestrate.py`. The same path applies when the caller is `earnings-reviewer`; those are the two calling agents that the Model Builder template names. Both are managed-agent templates in the same repository: `pitch-agent` turns comps, precedents and an LBO into a branded pitch deck, and `earnings-reviewer` goes from an earnings call and filings to a model update and a note draft.